# Who emits which span when the Messages tool runner calls the Claude API

An OpenTelemetry trace records one request's path through a system, and each step in it is a span. When an application uses the Messages tool runner, two parties write spans into the trace. The tool runner is the Anthropic SDK helper that executes your tools and returns their results to Claude.

**The SDK's share.** Three kinds of span come from the SDK inside your application: `anthropic.messages.tool_runner`, `anthropic.custom_tool_use`, and the `anthropic.messages.create` client span for each request. They appear only if you have set up SDK tracing.

**The API's share.** Inside each client span sits a server span, also named `anthropic.messages.create`, which the Claude API emits. Beneath it the API adds one `anthropic.model_request` span per model request. It also adds one tool span for every use of a server tool or MCP connector tool that it runs, for example `anthropic.tool_use web_search`.

**Where a tool runs shapes the trace.** The API executes web search itself, so the search fits inside one server span, with a model request before it and another after it. A custom tool is your own code. When the model asks for one, such as `get_weather`, the request ends. The tool runner then runs the tool, which shows up as `anthropic.custom_tool_use get_weather`, and it sends the result in a second `anthropic.messages.create` request that has its own client and server spans.

**Token usage repeats.** A request's usage is recorded on more than one of its spans. A sum over every span in the trace therefore counts the same tokens more than once.